Priya runs a tutoring app in which students talk through calculus problems with Claude for an hour or more. Her code does nothing about conversation length until the context window fills, and then it scrambles to summarize everything in the middle of a lesson.

The Claude Cookbook recipe "Session memory compaction", published January 16, 2026, offers a pattern called instant compaction. It is written in Python 3.11 or higher with the Anthropic SDK and `claude-sonnet-4-6`. The app sets a soft token threshold below the hard limit. Once the conversation reaches that threshold, a background task generates the session memory, which is a summary of the conversation so far. The work happens proactively while the student keeps chatting. Priya's current approach is reactive because it waits for a full context. With instant compaction, the summary is prepared ahead of time.